Imagine planning an agent on Claude Platform on AWS that batches many tool lookups into one script Claude writes, with Claude Mythos 5.1 penciled in as the model. That choice needs to change, because the platform lists no Mythos model for this capability. Listed alternatives include Claude Fable 5.1, Claude Opus 5.6, Claude Sonnet 5.6, and Claude Haiku 5.5, among fifteen Fable, Opus, Sonnet, and Haiku models in total. The capability is programmatic tool calling, used through the Messages API with the code execution tool at `code_execution_20260120` or later.